**Which files govern the floor layout record and its look**

Two shared files in the Claude for Manufacturing plugin shape the plant floor map. The record holding the layout is defined by `shared/contracts/floor-layout.md`, and the house style comes from `shared/artifact-style.md`, specifically its component named *Floor schematic*. The document that points to both, and that reads and writes the layout record, is the floor-schematic reference of the `daily-production-report` skill, brought in at step 9a.